**A local notification server never gets the call**

Tomás wrote a small server that runs on his laptop and records events from his coding sessions. He also works behind a proxy. After a reboot the records stop arriving, and Claude Code prints `It went directly, not through your proxy`. His first thought is to rewrite his proxy configuration.

That message comes from an HTTP hook, a Claude Code hook that sends a request to a server. It tells him that the request went directly instead of through his proxy. There are two ways to resolve it: check that the hook's server is running on your machine, or follow the fix given in the message itself. Tomás checks the first one, finds that his server never restarted after the reboot, and starts it again.